**File store: the prerequisite for the Files API**

The file store is the storage location that an operator supplies to a self-hosted Claude Managed Agents server for the contents of files. Until one is provided, the Files API stays off. The store can be a bucket, or it can be a directory when the servers run on one host. On self-hosted servers, the Files API that the store enables is in preview.